# Troubleshooting: the API rejects computer use tool results

**Applies to:** Claude Messages API requests that declare the computer use toolset, `computer_toolset_20260801`, where your application runs the desktop actions and builds the results.

**Symptom:** The opening request works, but the follow-up request that carries tool results is rejected.

**Cause 1: the loop handles only the first block.** One response can contain several `tool_use` blocks, known as a batch action. When any of them has no answer, the request fails with an `invalid_request_error`. Code written for a single call per turn therefore breaks on the API call right after a batch. To fix it, build one `tool_result` per `tool_use` block, set `tool_use_id` to that block's `id`, and place every result in the next `user` message.

**Cause 2: `toolset_name` is absent or wrong.** Results for member tools, the toolset's individual actions such as `left_click` and `screenshot`, have to include `"toolset_name": "computer"`. Omitting the field gets the result rejected, and so does naming a toolset that differs from the call's. Copy the value from the `tool_use` block onto its result.

**Cause 3: skipped actions were dropped.** After one action fails, the rest of the batch must not run, yet those blocks still count as unanswered unless you reply to them. Give each one an error result with this exact wording:

```json
{
  "type": "tool_result",
  "tool_use_id": "toolu_01Xf5W1sD8Q9aBcJ7kLmN2pQ",
  "toolset_name": "computer",
  "is_error": true,
  "content": "Not executed: an earlier computer action in this turn failed."
}
```

If your code also drives the browser use tool, keep the strings apart: that tool has a halt text of its own.